Each squad at a gym-management company owns one tool in a shared Claude Opus 4.7 assistant, and each checks only its own schema. Memberships, classes, lockers, billing and trainers all set `strict: true`, which holds Claude's tool inputs to the schema, and all have five parameters that may be omitted. Every tool looks small, yet the combined request is over a limit.

Strict tool use is part of structured outputs on Claude Platform. On Claude Mythos Preview and models numbered 5.5 or lower, its complexity limits apply to the total across all strict schemas in a single request. The cap on optional parameters, meaning those not listed in `required`, is 24. Four strict tools with six optional parameters each reach it exactly, and the gym's five tools with five each make 25.

The squads need one count for the whole request, and should make parameters `required` where possible.